Getting the categories right did not rescue an answer whose numbers were wrong. A reference listed 89.01% accuracy, $0.0004 per request and a 1.61-second 95th percentile response time. The answer under test also covered accuracy, cost and speed, but reported 92%, $0.03 and 50ms, and it was rejected. Leaving out the reference's key points or discussing another subject led to the same verdict. These rejections came from the LLM judge, Claude 3.5 Sonnet, grading Claude 3 Haiku's answers in the recorded end-to-end evaluation of the Claude Cookbook retrieval augmented generation (RAG) guide from July 2024.